**We're turning on prompt caching across three different Claude models. Can I look up what caching costs in one place, and is it the same rate for all three?**

The Claude Platform Pricing page lists the prompt caching rates: https://platform.claude.com/docs/en/about-claude/pricing. Check each of your models there, because the price of a cache read differs by model.

Cache reads cost 2.5% of the base input price on Claude Fable 5.2, Claude Mythos 5.2, Claude Fable 5.1 and Claude Mythos 5.1. They cost 5% on Claude Opus 5.6, Claude Opus 5.5, Claude Sonnet 5.6 and Claude Sonnet 5.5, and 10% otherwise. On Claude Mythos 5.1, with input at $10 per million tokens (MTok), a cache read is $0.25 / MTok, a 5m cache write $12.50 / MTok and a 1h cache write $20 / MTok.